**Granting a font-conversion agent exactly three abilities**

At a type foundry, an agent opens font source files, runs a build command and saves the results. The developer began switching off unneeded abilities one after another and kept wondering what was still on. Listing what is allowed is simpler. In Claude Managed Agents (beta), the built-in toolset `agent_toolset_20260401` accepts a `default_config` object, the baseline for every tool. Set its `enabled` to `false`, then name each wanted tool in `configs` with `"enabled": true`:

```json
{
  "type": "agent_toolset_20260401",
  "default_config": { "enabled": false },
  "configs": [
    { "name": "bash", "enabled": true },
    { "name": "read", "enabled": true },
    { "name": "write", "enabled": true }
  ]
}
```

The agent ends up with `bash`, `read` and `write`. The other five built-in tools stay off because no entry overrides the baseline for them.